**The dynamic workflows feature in self-hosted Claude Managed Agents**

With dynamic workflows, a beta feature, an agent on a self-hosted Claude Managed Agents server handles a large task by writing a script. That script starts many agents and combines what they return. The server executes it in the background, and each such execution is called a workflow run. An agent that has hundreds of documents to review might write a script that starts one agent for every document. Access to self-hosted Claude Managed Agents is requested through your Anthropic account team.